Of the addresses `https://cma.example.com`, `https://cma.example.com/console` and `http://cma.example.com`, only the first is a valid console address for a self-hosted Claude Managed Agents server. The second fails because it has a path. The third fails because `https` is required, and plain `http` works only when the host is `localhost` or a loopback address. An address such as `http://localhost` therefore qualifies. These rules govern `console.url`, the setting that risk detection alert emails link to.